Kwame looks after a handful of large retail customers and revisits each one every few weeks. Each time he sits down to research an account in Claude Cowork, he finds himself explaining the same background and restating how he wants the write-up done.

For someone who researches accounts regularly, a project is the right step. Kwame already keeps a working folder, meaning a folder on his machine that holds his last call notes, a saved 10-K and internal account docs, which Claude reads from and writes finished briefs back to. In Claude Cowork he can create a project from that folder, and his notes, instructions and memory then stay attached. A working folder is enough to produce a single one-page brief; the project is the addition meant for repeat research like his.